No raw URL should be visible anywhere in the Word document of an earnings update. Each link is instead clickable, blue, underlined, given meaningful display text and tested so that Ctrl+Click opens the correct page, and SEC filings point to the EDGAR viewer. A closing "Sources & References" list gathers dated earnings materials, prior period references and consensus data providers, including subscription data that cannot be linked. Anthropic's best-practices.md for the earnings-analysis skill, in the earnings-reviewer plugin of anthropics/financial-services, rates these hyperlink rules critical.